Hours taken from an unapproved CAD-based estimate stay out of a quote unless the estimator allows them during the run, and then the internal cost sheet notes who allowed them and that the model had not been confirmed. An estimate priced to the wrong drawing revision is blocked outright as belonging to a different part, which Claude detects when `drawing_revision_priced_to` does not match the intake line's `revision`. Approval itself is the estimator's Gate 3 sign-off on model, tolerance reading and operation list, shown as `approval.status` of `confirmed` versus `draft`. These rules belong to quote-build in Anthropic's Claude for Manufacturing plugin.